With `async_tools` enabled on a Claude Managed Agents session, an approval has a narrower effect than it has in a default session. A tool call that is waiting for a person to allow or deny it is held, but only that call: the agent itself is free to continue with other work. Leave async tools off for any application in which all work must stop while a person decides.